Asking whether the final work that an audience encounters contains AI-generated material divides five AI roles into a set of three and a set of two. The pair is Co-Creator and Medium. Across the line from them, Consultant and Tool Builder share a side with No AI. This grouping comes from the lesson "AI roles as Delegation outcomes" in Claude Academy's course "AI Fluency for Creative Work".